# Troubleshooting a Kubernetes restore of self-hosted Claude Managed Agents

These entries cover the stage after a database backup has replaced the current database. At this stage you deploy only the server chart, from the top directory of the archive for the release that the backup came from:

```bash
helm upgrade cma-server kubernetes/server/chart --namespace cma-server -f cma-server-values.yaml --wait
```

**The servers stay stopped.** If the deployment uses autoscaling, the usual `helm upgrade` does not start servers that were stopped. Follow the dedicated two-step procedure for autoscaled servers.

**The command fails, yet the servers are ready.** Look at the environment key of the dispatcher, the component that manages sandboxes. That key may have been created after the backup.

**The encryption key was rotated after the backup.** One key is not enough. In the server's Secret, put the newest key in `CMA_STORE__CREDENTIALS_ENCRYPTION_KEY` and the key from the time of the backup in `CMA_STORE__CREDENTIALS_ENCRYPTION_KEYS_RETIRING`. The same pair applies to a server configured through `.env`.

**A revoked worker key works, or a recent key is missing.** Environment keys, which workers authenticate with, revert with the database. Revoke again every key that you revoked after the backup. Give your own workers a new key if theirs is gone.

**`kubectl` finds no pod when you copy a sandbox's `/workspace`.** Here `$SANDBOX` holds the sandbox name. Install `jq` and use it to turn the sandbox's pod template into a temporary pod, `copy-workspace-$SANDBOX`, that mounts the persistent volume claim `workspace-$SANDBOX` read-only. When the pod is Ready, archive the files and remove it, using the environment's namespace after `-n`:

```bash
kubectl -n cma exec "copy-workspace-$SANDBOX" -- tar -C /workspace -cf - . > "$SANDBOX.tar"
kubectl -n cma delete pod "copy-workspace-$SANDBOX"
```